**Allowed plugin MCP servers**

**Allowed plugin MCP servers** is a field on the **Connectors** page under **Organization settings > Desktop 3P** in the Enterprise Admin Console. With it, Claude Code in the terminal connects only to remote Model Context Protocol (MCP) servers whose URL matches one of the entries. Built-in servers and the computer's managed servers are exempt from this rule. Servers defined in developers' settings and in projects' settings are ignored.